**Q: Hi! I'm pretty new to currency markets and trying the FXMacroData plugin in Claude. There's a skill just called fxmacrodata. What kinds of questions is it for?**

The `fxmacrodata` skill in the FXMacroData plugin tells Claude to use FXMacroData tools for a range of currency and economic topics. On the foreign exchange (FX) side, these include currency pairs, FX spot rates, FX sessions and COT (Commitments of Traders) positioning. On the economic side, they include central-bank policy rates, CPI (consumer price index) and inflation, GDP, jobs data, bond yields, commodities and economic release calendars. A question about a central bank's policy rate, or about an upcoming jobs release, falls within the topics this skill names.